A logistics company holds separate Zoom meetings for its Tokyo, Seoul and Madrid teams, each in a single language. The developer of its transcription tool needs the right number for each one.

Zoom RTMS identifies a transcript's source language by a numeric ID in `src_language`. The troubleshooting guide in the partner-built Zoom Plugin for Claude (repository anthropics/knowledge-work-plugins) lists these IDs, a selection from a fuller list in its Data Types reference:

| ID | Language |
|---|---|
| 9 | English |
| 4 | Chinese (Simplified) |
| 20 | Japanese |
| 21 | Korean |
| 28 | Spanish |

Meetings in Japanese use 20, those in Korean 21 and those in Spanish 28. A fixed-language setting for Japanese also disables Language Identification (LID), the automatic detection and switching of languages:

```javascript
transcript: {
  content_type: 5,
  src_language: 20,  // Japanese
  enable_lid: false
}
```